**Q: In a Claude Code cloud session, `/schedule` says it's not available here. Workaround?**

Use the web UI. The `/schedule` command doesn't work inside a cloud session, where submitting it answers that the command isn't available in that environment. You can create and manage cloud scheduled tasks at claude.ai/code/routines instead.

The same route works when your CLI sign-in is what blocks `/schedule`, for example when Claude Code is authenticated with a Console API key. Two conditions apply on the web page: you need a Pro, Max, Ultra, Team, or Enterprise account there, and your organization's settings and roles must allow scheduled tasks. Cloud scheduled tasks in Claude Code are in research preview.